Lucas, a DevOps lead, prefers to fix everything from the command line. The API has disabled his organization's trace export target, and he is considering having Terraform tear it down and build a fresh one.

That can work, but it carries a risk. For a telemetry destination in Anthropic's Terraform provider (an OpenTelemetry endpoint that receives a workspace's spans), running `terraform apply -replace` does give an enabled destination. It deletes the old destination first, though, so export stops if the API refuses the new one.

Terraform does not change a destination's `state`, the attribute that says whether it receives deliveries. The other way for Lucas to enable the destination again after the API disables it is to use the Console or the API.